**Giving Claude a task rather than a question**

Anthropic's Claude product overview page (claude.com/product/overview) describes Claude as something to delegate work to. Under the heading "Give Claude more," it says "Hand Claude a task, not just a question," and it names routines, tangled ideas and big projects as work to bring.

The page divides this into three numbered ways of working. The first, "Take tasks off your desk," asks Claude for more than an answer: mining data, pulling information together or making a first draft, so that the user gets time back to make a call. The second, "Turn ideas into something real," starts from a half-formed idea and returns a polished deck, a working prototype, a financial model or a draft that the user can edit and put their name on. The third, "Extend what you can do," covers building on ideas, clarifying problems, uncovering insights, expanding logic and taking on work that the user couldn't get to before.

Anthropic also states how the delegation works. Users can hand off tasks on the go or on a schedule, steer from anywhere, and edit anything before it goes out. The page points to connectors for the tools that people already use.

Illustrative demos follow, each showing a request and the steps taken, and each labelled "Opus High." The tools that appear in them include Google Calendar, Gmail, Google Drive and Google BigQuery; Microsoft Word, Microsoft Excel and Microsoft PowerPoint; Slack, Amplitude, Salesforce and Gong; and, in the legal examples, CourtListener and Everlaw.